Which model writes the most text in a bedtime-story app? The developer's report keeps putting first whichever model has the most tokens overall, so they download everything and re-sort it locally.

The Usage and Cost Analytics API (beta) can do that ranking. `GET /v1/organizations/analytics/usage` reports token counts by type and sorts by `total_tokens` when `order_by` is omitted. It also accepts `output_tokens`, `uncached_input_tokens`, `requests`, or `time`. In Python:

```python
client = anthropic.Anthropic()

rows = client.beta.organization.analytics.usage.list(
    starting_at="2026-09-01T00:00:00Z",
    ending_at="2026-10-01T00:00:00Z",
    group_by=["model"],
    order_by="output_tokens",
)
```

The largest rows come first by default. These sort values belong to the usage endpoint. The cost endpoint, `GET /v1/organizations/analytics/cost`, accepts only `amount`, `list_amount`, or `time`, so ranking by `requests` has to happen on the usage endpoint.